The web-artifacts-builder skill, part of Anthropic's anthropics/skills repository, lists testing or visualizing a claude.ai artifact as Step 5 of its workflow and calls it "a completely optional step." Claude is to perform it only if it is necessary or requested. When testing does happen, the skill says to use the available tools, which include other Skills and built-in tools like Playwright or Puppeteer.